To judge whether a Claude API bill is driven by fresh input, cached input, cache writes or output, a developer needs those amounts counted separately. Fresh input appears as `uncached_input_tokens`, cache hits as `cache_read_input_tokens`, and output as `output_tokens`. Cache writes take two fields, `cache_creation.ephemeral_5m_input_tokens` and `cache_creation.ephemeral_1h_input_tokens`. These are the quantities that cost levers change, and every row carries this split in the Usage and Cost Analytics API's response to `GET /v1/organizations/analytics/usage`.